`qm_interactions:write` and `qm_interactions:write:admin` are the two scopes in the Zoom Quality Management group of Zoom's classic OAuth scopes. They share one description, "Manage the interactions." Whereas most entries in the Zoom plugin's `classic-scopes.md` reference (anthropics/knowledge-work-plugins) are followed by a list of associated APIs, the file gives no such list for either of these scopes.